**Q: Claude made me a widget and I love it, but I can't figure out how to get it onto my iPhone's Home Screen. What do I tap?**

You add a Claude widget from the iPhone Home Screen itself. Anthropic's steps, published with its December 14, 2026 announcement of Claude's Home Screen widgets, are:

1. Touch and hold the Home Screen.
2. Tap Edit > Add Widget > Claude.
3. Swipe to Widgets and tap Add Widget.
4. Tap Choose and pick your widget.

The last step is where you select the specific widget Claude built for you. Widgets require iOS 26.4 or later on iPhone, along with an updated Claude app.